**Need the session ID and run ID for a workflow run. K8s, self-hosted Claude Managed Agents. Command?**

List the open runs with the `sched` subcommand of `cma-server`, executed in the server's deployment:

```bash
kubectl -n cma-server exec deployment/cma-server -- /usr/local/bin/cma-server sched -config /etc/cma-server/config.yaml runs
```

The listing gives you the session ID and run ID of the open workflow runs, which are the background executions of scripts that agents write through dynamic workflows (beta). Check your server values file before running it: when the file sets `earlierNames: true`, the command needs the earlier object names in place of these. Those two IDs are what you pass to `end-run` if you go on to end one run.